Before writing any code for her new side project, Amara sits down to draft pages of instructions for Claude Code, trying to anticipate everything it might get wrong. An hour in, she cannot tell which rules matter.

Claude Academy's Claude Code 101 course recommends the opposite order. The instructions she is drafting would go in CLAUDE.md, the Markdown file in the project root that Claude Code reads at the start of every session, and the advice is to begin a project without one. Working that way shows where she constantly has to course-correct Claude. Those recurring corrections are what the file needs, so the eventual CLAUDE.md stays compact and holds only necessary information. When Amara is ready, she runs `/init` to have Claude generate the file.